The `cocounsel-legal:deep-research` skill, which runs Westlaw Deep Research in the CoCounsel Legal plugin, tells Claude how to act on a status check that shows success or failure. When `is_terminal` is true and status is 'complete', Claude is to fetch the report using the `conversation_id`, the identifier returned at the start of the research:

```
legal_research_get_deep_research_report(conversation_id)
```

When status is 'failed', Claude is to stop. It then reports the `error_type` and `failure_reason` to the user in plain language, without exposing those field names.